# How to connect the GitHub MCP server to a Claude Agent SDK agent (Python)

MCP (Model Context Protocol) is an open standard for connecting AI agents to external tools. These steps follow the Claude Cookbook notebook "The observability agent" (September 12, 2025), which attaches the official GitHub MCP server to an agent.

**1. Prepare the token and Docker.** Put a GitHub Personal Access Token in `.env` as `GITHUB_TOKEN="<token>"`. Docker must be running, because the server runs in a container.

**2. Describe the server as a dict.** The token changes names on the way in. Your code reads `GITHUB_TOKEN`, while the container receives `GITHUB_PERSONAL_ACCESS_TOKEN`, which is set under `env` and named after Docker's `-e` flag.

```python
import os
from dotenv import load_dotenv
from claude_agent_sdk import ClaudeAgentOptions, ClaudeSDKClient

load_dotenv(override=True)
github_mcp = {
    "github": {
        "command": "docker",
        "args": ["run", "-i", "--rm", "-e", "GITHUB_PERSONAL_ACCESS_TOKEN",
                 "ghcr.io/github/github-mcp-server"],
        "env": {"GITHUB_PERSONAL_ACCESS_TOKEN": os.environ.get("GITHUB_TOKEN")},
    }
}
```

**3. Pass the dict to the client and run the loop.**

```python
messages = []
async with ClaudeSDKClient(
    options=ClaudeAgentOptions(
        model="claude-opus-5-5",
        mcp_servers=github_mcp,
        allowed_tools=["mcp__github"],
        disallowed_tools=["Bash", "Agent", "WebSearch", "WebFetch"],
        permission_mode="acceptEdits",
        setting_sources=[],
    )
) as agent:
    await agent.query(
        "Search for the anthropics/claude-agent-sdk-python repository and give me a few key facts about it."
    )
    async for msg in agent.receive_response():
        messages.append(msg)
```

The `query` call sends the prompt, and `receive_response()` yields the messages one by one. An empty `setting_sources` list leaves out user and project settings, so only the server configured here is used.

**4. Read the answer.** The final text is on the last message, at `messages[-1].result`. In the notebook's recorded run, `claude-opus-5-5` answered this prompt after a single call to `mcp__github__search_repositories`.